**Q: `-32602 Can not found tool` from Zoom MCP. Meaning?**

The tool name you requested is not exposed by the active MCP (Model Context Protocol) server. That is the explanation in the error reference of the Zoom plugin's `zoom-mcp` skill, and its fix is to re-run `tools/list`, the discovery call, and use the current tool names for that endpoint.

The endpoint matters because Zoom splits its tools across servers. The skill lists `get_meeting_assets`, `search_meetings`, `get_recording_resource` and `recordings_list` as the current tools on the main server, while Zoom Docs tools belong to the separate `zoom-docs-mcp` server and Whiteboard has its own endpoint.